`name` (String) is the only required argument of the `anthropic_service_account` resource in the Anthropic Terraform provider, which is in public beta. It is a slug identifier, meaning it is made of lowercase letters, digits and hyphens. The value must be unique within the organization, and a duplicate name returns 409.

```terraform
resource "anthropic_service_account" "example_service_account" {
  name = "ci-deploy-bot"
}
```